A tenth-grade literature teacher has students who finish the short story analysis easily, and he wants a task that stretches them instead of lengthening their workload.

Rule R7 in the ELA reference of Anthropic's `k12-lesson-differentiation` skill says a real above-level extension requires at least one of six types, because it must demand new thinking:

- **Author's craft analysis:** why the author made a choice and what effect it creates.
- **Perspective shift:** retelling from another point of view, arguing the opposing claim, or rewriting from a different rhetorical purpose.
- **Cross-text synthesis:** connecting to a second text.
- **Structural insight:** a generalization about genre, structure or author strategy.
- **Open generative task:** producing something new, such as a counterargument.
- **Forward-standard preview:** a real conceptual element from a higher-grade ELA standard, not just its vocabulary.

Asking them to retell the story from another character's point of view would qualify as a perspective shift.